# Code review: a watcher script for a Bedrock session thread

The pull request adds a shell script that follows one Managed Agents thread (Claude API beta, Amazon Bedrock) and is meant to feed a view of the agent's reply as it is being written.

```bash
curl https://bedrock.$AWS_REGION.amazonaws.com/anthropic/v1/sessions/$SESSION_ID/threads/$THREAD_ID/stream \
    -H 'anthropic-version: 2026-10-21' \
    -H 'anthropic-beta: managed-agents-2026-04-01' \
    --aws-sigv4 "aws:amz:$AWS_REGION:bedrock" \
    --user "$AWS_ACCESS_KEY_ID:$AWS_SECRET_ACCESS_KEY" \
    -H "x-amz-security-token: $AWS_SESSION_TOKEN"
```

**Signing: approved.** The request is signed with AWS SigV4 through `--aws-sigv4 "aws:amz:$AWS_REGION:bedrock"`, the key pair goes in `--user`, and the session token goes in `x-amz-security-token`. This matches the documented call for Stream Session Thread Events.

**Headers: approved.** Neither Anthropic header is required by this endpoint. The values used, `2026-10-21` for the `anthropic-version` string and `managed-agents-2026-04-01` for the `anthropic-beta` array of `AnthropicBeta`, are the ones in the documented example.

**Live text: change requested.** The URL has no `event_deltas[]` query parameter, so this connection gets no previews of events in progress. Add `agent.message` as a value. The stream then delivers `content_delta` fragments while the agent's message is being produced. Those fragments are best-effort, and the finished event is what carries the complete content.

**Thinking indicator: optional follow-up.** The parameter's type, `BetaManagedAgentsBedrockDeltaType`, allows `agent.message` and `agent.thinking`. It takes one or more event types and can be repeated. Since previews are sent only for the types requested, adding `agent.message` alone will not produce a signal that extended thinking has started. That needs `agent.thinking` listed as well.